After many agents have summarized a month of support calls for a bicycle manufacturer, one summary about brake complaints looks thin. The developer wants the main agent to message the agent that wrote it and ask for more.

Whether that is possible depends on how the work was handed out. In Claude Managed Agents multiagent orchestration (beta), this job was a workflow run: the agent wrote a workflow, a program that runs many agents in phases and combines their results, and the server executed it in the background.

The developer can read each thread of the run, including the one on brakes. The agent cannot send follow-up messages to those threads, and the server archives every one of them by the end of the run. Where follow-up questions are expected, subagents are the better choice, since a subagent's thread stays available until you archive it.